**I added a `gcp_access_token` entry to my Agent Proxy's secrets file. What's left before sessions get Google tokens?**

Two things remain for the self-hosted Agent Proxy, and they apply to both `identity: gcp_access_token` and `identity: gcp_id_token` entries. Restart the proxy, which you need after every addition or change to the entry. Then, on claude.ai, add a new custom connector to a Claude Tag bundle and enter the entry's hosts in **Allowed websites**. Under **Credential type**, pick the type matching the entry's `identity` value from the **Self-hosted agent proxy** group, fill in that type's field, and click **Connect**.

The conditions for secret references apply here too: you need permission to manage your whole organization, and one of its self-hosted environments needs an Agent Proxy key that isn't revoked or expired.